The published key fingerprints table, kept by Anthropic outside the API, records both upcoming and past signing keys of the Access Transparency log (beta, Compliance API). A planned new key is listed at least 30 days before it signs its first checkpoint. Retired keys are not removed and remain with their service dates. When the change is a planned rotation, the `log_keys` array from `GET /v1/compliance/transparency_log/keys` shows the new key during that notice period as well.